`summaries` was a field in the activity summaries response of the Claude Enterprise Analytics API until Claude API version `2026-10-21` removed it. The field to use instead is `data`. Only requests on that version are described here: once a client sends `anthropic-version: 2026-10-21`, the activity summaries response has no `summaries` field, and code that read it must read `data`.